A logistics company runs a nightly script that removes old service secrets from its Claude Tag setup. Most deletions succeed, but one entry keeps coming back with a `400`, even though the script can fetch that same entry without trouble.

The script uses the Claude Tag API, a beta for Claude Enterprise organizations only, where a Bundle holds credentials. The stubborn credential has `read_only` set to `true`. Such a credential can be read through the API, but an update or a delete returns `400` with the error code `credential_read_only`.

Retrying won't help, because people change and delete a read-only credential in claude.ai. The script should check `read_only` on each credential returned by `GET /v1/organizations/claude_tag/bundles/{bundle_id}/credentials`, skip those marked `true`, and list them for a person to handle in claude.ai.